`sup` is the command-line interface (CLI) that drives the workflows covered by Preset CLI Skills, a plugin in the Claude marketplace. The tool is distributed through PyPI, the Python Package Index, and its package name differs from the name of the CLI. The CLI is called `sup`, while the package is published as `superset-sup`.